**Is restoring just the tool_use message enough?**

*Our trimming removed the turns that held an async call, and the late result now fails with ``unexpected `tool_use_id` found in `tool_result` blocks``. I have an archive. Can I paste back only Claude's `tool_use` turn?*

Restore more than that. In the Claude Messages API, the messages that you put back have to include the call and its results. Take them from your own copy. The same repair applies when the messages vanished because you dropped everything before a `compaction` block. If you have no copy, remove every result of that call from the request. Claude doesn't receive what you remove, but a later tool call can return the output.